**Can Anthropic's pitch-deck skill build me a new investor presentation from a blank file?**

No. The pitch-deck skill, which ships in the pitch-agent plugin of Anthropic's anthropics/financial-services GitHub repository (at `plugins/agent-plugins/pitch-agent/skills/pitch-deck/SKILL.md`), states that it is "Not for creating presentations from scratch." Its purpose is to populate investment banking pitch deck templates with data taken from source files. It applies when you hand over a PowerPoint template to be filled in, when you have Excel or CSV data that belongs on slides, when you mention populating or filling a pitch deck template, or when data needs to move into slide layouts that already exist.